A game studio's counsel has a nagging worry about the company copying its artwork: has it been in court over this kind of thing before, and who represents it? The cease-desist skill in Anthropic's claude-for-legal ip-legal plugin asks both questions before drafting a cease-and-desist (C&D) letter.

Its diligence includes a quick PACER / Court Listener pass for the counterparty's prior IP litigation, as plaintiff or defendant. The skill's reasoning is that a repeat litigant, or a counterparty quick to seek declaratory judgments ("DJ-happy"), changes the calculus. It also flags any prior C&D campaigns in the industry.

Separately, the skill looks for known outside IP counsel, noting the firm and the lead partner if identifiable from prior filings. Finding nobody still counts, because the skill treats "No counsel on file" as itself a data point.